**I set `output_config.format` on my Claude API request, assuming it would also fix the malformed arguments my tools receive. It didn't. What am I missing?**

That parameter configures JSON outputs, and the response schema it carries applies only to Claude's direct output. Tool calls fall outside it, so it doesn't constrain the inputs your tools receive.

When invalid tool inputs break your application, use strict tool use, the other feature under structured outputs. Set `strict: true` on your tools, which guarantees schema validation on tool names and inputs. If your code also parses Claude's final answer as JSON, keep `output_config.format` in place, since both features can be used in one request.